A solo founder has spent days comparing approaches for a new feature, and her findings are a shapeless heap. She has also written a specification for the feature, but it describes the end result and gives her no list of things to do on Monday. Her documents are in Notion and she codes with Claude Code.

Two skills in the Notion plugin for Claude Code address these separate problems. Research Documentation is for structuring research findings, so it applies to her comparison work. Spec to Implementation is for turning specifications into actionable tasks, so it applies to the feature spec. Both come from the Notion Cookbook and belong to the set of four specialized skills that the plugin includes, alongside Knowledge Capture for organizing information and Meeting Intelligence for processing meeting notes.